# Questions and answers: building Claude clients for Amazon Bedrock in compiled languages

These answers concern Anthropic's SDKs on Bedrock's `bedrock-runtime` endpoint. They use `us.anthropic.claude-opus-4-6-v1`, the Claude Opus 4.6 ID whose `us.` prefix selects the US regional (CRIS) endpoint.

**Which Java class connects the client to Bedrock?**
`BedrockBackend`, in the package `com.anthropic.bedrock.backends`. Pass it to the builder as `AnthropicOkHttpClient.builder().backend(BedrockBackend.fromEnv()).build()`. Credentials come from the default AWS credential provider chain. The regional ID goes in `.model("us.anthropic.claude-opus-4-6-v1")` on `MessageCreateParams.builder()`.

**What is the Go equivalent?**
Import `github.com/anthropics/anthropic-sdk-go/bedrock` and write `anthropic.NewClient(bedrock.WithLoadDefaultConfig(context.Background()))`, which uses that same default chain. Then call `client.Messages.New` with an `anthropic.MessageNewParams` value containing `Model: "us.anthropic.claude-opus-4-6-v1"`.

**Why does C# setup include a `throw`?**
`AnthropicBedrockCredentialsHelper.FromEnv()` is awaited and may yield null. The guard stops construction of the client, a type in the `Anthropic.Bedrock` namespace, when that happens:

```csharp
AnthropicBedrockClient client = new(
    await AnthropicBedrockCredentialsHelper.FromEnv()
    ?? throw new InvalidOperationException("AWS credentials not configured.")
);
```

`AWS_REGION` supplies the region for default credentials. Requests go through `client.Messages.Create` with a `MessageCreateParams` that sets `Model`, `MaxTokens` and `Messages`.

**Does Rust need anything extra for Claude Opus 4.6?**
Yes. Any model numbered 4.6 or lower needs a version header on the builder from `anthropic::platforms::bedrock`, whether the ID starts with `global.` or a regional prefix:

```rust
let client = bedrock::ClientBuilder::from_env()
    .region("us-west-2")
    .default_header("anthropic-version", "bedrock-2023-05-31")
    .build()?;
```

**Is the newest SDK suitable for this model?**
The latest SDK sends API version `2026-10-21` by default. Models numbered 4.6 or lower don't support it on Bedrock, and such requests can return a 400 error.